Phase 4, Impact Assessment, uses Skill 3 for about 2-3 days in the complete workflow of the scientific-problem-selection skill in Anthropic's Bio-Research plugin. It categorizes the project type, selects an appropriate optimization function, scores the project on both of its axes, compares it to benchmarks, articulates value system alignment and develops a communication strategy for different audiences, all recorded in a 2-page Impact Assessment Document. Its Literature Integration Point 3 identifies high-impact exemplars in the field, analyzes their framing and evaluation, benchmarks potential impact and clarifies field expectations.